Priya runs the platform team at a logistics company. She keeps a spreadsheet of Workspace changes and applies each one by hand, and she would like a script to do it instead.

The Claude API has an Update Workspace endpoint for this job: `POST /v1/organizations/workspaces/{workspace_id}`. The Workspace to change is identified by `workspace_id`, a string placed in the URL path rather than in the body. The `anthropic-version` header is optional. The call returns a `Workspace` object, which her script can read afterwards.

```bash
curl https://api.anthropic.com/v1/organizations/workspaces/$WORKSPACE_ID \
    -H 'Content-Type: application/json' \
    -H 'anthropic-version: 2026-10-21' \
    -H "Authorization: Bearer $ANTHROPIC_API_KEY" \
    -d '{"name": "Workspace Name"}'
```

Her script can loop over the spreadsheet rows, put each ID into the path, and send one POST per Workspace.